A freelance developer wants to try per-agent network limits on his laptop over a weekend and needs to know what to install first.

The demo in the `openshell-policy` quickstart (anthropics/claude-quickstarts) runs the Discover phase, the staging mode for learning what a Claude Managed Agents agent needs, on one laptop. He must run the `../openshell/` quickstart first. It installs NVIDIA OpenShell 0.1.2, checks Docker, `jq` and the `ant` CLI, and shows one sandbox per session working. The policy demo needs those plus Python 3.11 or later.

There are two ways to run the gateway. The README's main steps use the one `../openshell` installs. The alternative runs it in Docker, for machines where OpenShell's binaries cannot run, and is covered in an appendix. The README notes that the whole demo has run end to end only the second way, with the gateway in Docker.